**Q: Pulling positions through `internalAccount` times out for our org, and the alternative TRES query I tried comes back empty. What's the intended workaround?**

A: The `tres-asset-balance-validation` skill in the TRES Finance plugin for Claude Code addresses both problems. When the `internalAccount` query times out on positions, it tells Claude to use `getStatelessWalletsPositions` instead, called per wallet, platform and application. That query must be given the `application` parameter; without it, the query returns empty, so check that parameter first when you get no results. The skill also warns that an `internalAccount` query asking for both `balances` and `positions` will time out for large organizations, and it splits the work so the first query fetches wallets and balances only.